Rosa has finished reworking the plan for her fitness app, but the job is not over. The CEO wants a brief version, developers want detail, customers need to hear about a delayed feature, and the tickets still show old statuses.

The last step of the roadmap-update skill in Anthropic's Product Management plugin addresses this. After generating the roadmap, the skill tells Claude to offer to format it for a specific audience: an executive summary, engineering detail or a customer-facing version. It also tells Claude to offer to draft communication about the roadmap changes. A third offer is conditional: if a project management tool is connected, Claude is to offer to update ticket statuses. All three are offers, so Rosa picks the ones she wants. If her team's tracker is not connected, the ticket offer does not apply.